# Finding current Claude API prices

**Goal:** get the most up-to-date prices for the Claude API before estimating what a project will cost.

1. Go to Anthropic's pricing page. It is the place where the most up-to-date Claude API prices are found.
2. Take the figures for the estimate from that page. If a number in an older spreadsheet or a colleague's notes differs from it, use the pricing page, since it carries the most current prices.
3. Look up prices for the particular model that the project uses. The price of a cache read, for example, differs by model, so no single figure holds for all of them.

The Claude Help Center gives the same direction. Its article "How can I learn more about Claude API pricing?", dated March 16, 2026, lists no prices of its own. Its whole answer is a referral to the pricing page. The article is filed under Pricing and billing in the Claude API and Console collection.

Paying for usage is a separate question from finding a price. The Help Center has a related article on it, titled "How do I pay for my Claude API usage?"